Claude Fable 5.2 has no way to read thinking blocks that Claude Opus 5.6 wrote. If a conversation begun on `claude-opus-5-6` continues on `claude-fable-5-2`, the API removes those blocks and returns no error. Conversations that depend on their earlier reasoning should be completed on Claude Opus 5.6. The reverse switch behaves differently: going from Claude Fable 5.2 to Claude Opus 5.6 preserves the reasoning.